**Q: My agent definition has outgrown command-line flags. Can I hand `ant` the whole request as one document?**

Yes. The `ant` CLI for the Claude API reads a complete request body from stdin, in JSON or YAML. What matters is that the body is already available at the moment `ant` starts, and three shell forms are suited to that: a heredoc, a here-string (supported in bash and zsh), and redirection from a file. With the beta agents command they look like this:

```sh
# heredoc
ant beta:agents create <<'YAML'
name: Research Agent
model: claude-opus-5-6
YAML

# here-string, bash and zsh
ant beta:agents create <<<"$body"

# file
ant beta:agents create < agent.yaml
```

Avoid supplying the output of a command that is still running, since `ant` checks stdin only once and waits no more than 10 ms.